Before importing her company's Claude roles into an internal directory, a database designer at an engineering firm needs to know which columns to create.

The roles come from List RBAC Roles (`GET /v1/organizations/rbac_roles`), a beta Claude API endpoint available to Claude Enterprise organizations only. Each role-based access control role arrives as a `BetaRBACRole` object with six fields: `type`, `id`, `created_at`, `display_name`, `source` and `updated_at`. One entry looks like this:

```json
{
  "id": "rbac_role_016J8xVtKpDq3Wy9ZmN2hR4s",
  "created_at": "2024-10-30T23:58:27.427722Z",
  "display_name": "Project Editor",
  "source": {
    "type": "built_in"
  },
  "type": "rbac_role",
  "updated_at": "2024-10-30T23:58:27.427722Z"
}
```

The top-level `type` is always `"rbac_role"`, so it does not tell roles apart. The `source` field is a nested object whose own `type` tells whether the role is built-in or custom, and more values may be added. The remaining four fields are strings.